**Rebuttals arriving live in a debate-practice tool**

Students argue a motion against Claude and watch each rebuttal appear as it is written. Every round then resends the conversation so far. After enabling thinking on the Claude API, the developer's plan is to glue everything that arrives into one long string and post that string back as history.

Both halves of this plan touch defined behavior. With thinking in use, a response can hold thinking blocks and redacted thinking blocks. The Claude API specifies how these blocks stream, and it also specifies how to send them back.

The developer replaces the improvised string with two pieces of code. The receiving side follows the streaming rules for both kinds of block. The sending side follows the rules for returning both kinds in the next round's request. Each side is tested separately, since getting one right says nothing about the other.